An in-house lawyer works at practice level only, so the regulatory-legal plugin in Anthropic's claude-for-legal repository leaves per-matter isolation switched off unless someone enables it. Private-practice users get it enabled during cold-start, the interview that runs when the plugin is first set up. The other route is to open the practice-level CLAUDE.md, which stores the practice profile, and edit what appears under `## Matter workspaces`. The feature that this default governs is matter workspaces, managed by the `matter-workspace` skill.